Rafael, a student listing his first plugin, pastes the address of his public GitHub repository into the form, and the checks pass. He assumes his accounts are set up properly, so he is puzzled when a later step stops and asks about GitHub.

The passing result said nothing about his GitHub access. In the developer portal for Anthropic's directory (claude.ai/directory/manage), **Validate** runs the directory's validation checks on the plugin. For a public repository it doesn't run the push-access check, which confirms that the GitHub account connected on claude.ai can push to the repository. **Validate** can therefore pass before GitHub is connected.

The push-access check happens when the submission is created or submitted. Rafael should connect a GitHub account with push access in the Claude organization he submits from, using **Connect GitHub** in the portal's message, and try again.